**Getting 431s from the Claude apps gateway. Can I set `max_request_header_bytes` to 512 KiB to make them go away?**

That won't work. A `431` means the request's headers, added together, exceed the gateway's header limit, which is 256 KiB. The `limits.max_request_header_bytes` key in `gateway.yaml` is unset by default and works in one direction only: it can bring the limit below 256 KiB, while any value above 256 KiB has no effect.

Check whether the key is already set to something smaller, since in that case you have room to go back up to 256 KiB. If it is unset, you're already at the ceiling, and the request's headers themselves have to get smaller.